Priya runs the platform team at a logistics company. A colleague asked her to confirm that one particular engineer belongs to the Workspace used for their shipping assistant. She already has both IDs and wants the record for that one person and nothing more.

The Claude API has an endpoint for this called Get Workspace Member. It appears in the beta organization section of the API reference, and it retrieves a single member of a Workspace. Priya sends a GET request to this path:

```
GET /v1/organizations/workspaces/{workspace_id}/members/{user_id}
```

She replaces `{workspace_id}` with the ID of the Workspace and `{user_id}` with the ID of the engineer. Because the path names both a Workspace and a User, the reply concerns exactly one membership, which is what her colleague asked about.